The `create()` method of the Message Batches API in the Claude PHP SDK takes a named argument, `requests:`, containing a list of request entries. One call sends all of them to the Claude API together. Each entry pairs a `customID` (the caller's label for that request) with `params` (the message request itself), and the call returns the batch.

```php
$batch = $client->messages->batches->create(requests: [
    ['customID' => 'req-1', 'params' => [...]],
    ['customID' => 'req-2', 'params' => [...]],
]);
```

The returned `$batch->id` is used afterward for polling and for reading results.